**Someone re-saved an attestation without really editing it. Would an allowlist rule notice?**

*Also, where does the list itself live?*

It would, if that person is not on your list. Anthropic's sample Security posture allowlist rule fires when an attestation is recorded, changed, saved again, or cleared by any actor other than a listed `user_actor` or a `system_actor`:

```sql
type == "org_security_control_attestation_updated"
AND actor.type != "system_actor"
AND NOT (actor.type == "user_actor" AND actor.user_id IN allowed_user_ids)
```

You keep `allowed_user_ids` in your security information and event management (SIEM) system, filled with the `user_id` values of the people who manage attestations. Key it on `actor.user_id`. In the Compliance API Activity Feed, `actor.email_address` is the address the person had when the activity was recorded.